Three kinds of question can be seen in one skill's examples for querying an investigation log. One looks up a single party's statement about an event: "What did the respondent say about the December team dinner?" Another compares accounts: "Where do the complainant's and respondent's accounts conflict?" The last asks about outstanding needs: "What do we still need?" Each follows the command `/employment-legal:investigation-query [matter name]`, which runs the `investigation-query` skill in the Employment Counsel Plugin of Anthropic's claude-for-legal repository.